**Q: I run a small nonprofit, and NDWA's Ask Aya makes it look like you can just add AI and scale your impact. Was it that easy for them?**

The National Domestic Workers Alliance (NDWA) says otherwise. Laura Liibbe, its senior director of product, told Anthropic that scaling this kind of impact work can look easy, "like you just use AI to solve the problem." The much harder job, in her view, is building a durable digital product that is embedded in an organization, connected to the rest of a human-centered ecosystem, and verifiably providing accurate and helpful information. She called it a deep process involving human capacity, subject matter expertise, trust, and building in real internal processes. NDWA built Ask Aya, its support tool for domestic workers, on Claude.